**Q: How do I change what Claude Code prints on screen for Claude's replies? What should my hook return?**

Use a MessageDisplay hook, which runs as an assistant message streams and receives the new text in its `delta` input field. Return JSON with `displayContent` inside `hookSpecificOutput`, and set `hookEventName` to `"MessageDisplay"`:

```json
{
  "hookSpecificOutput": {
    "hookEventName": "MessageDisplay",
    "displayContent": "Here is the plan:\n"
  }
}
```

Claude Code renders the `displayContent` text in place of that delta. To leave a batch alone, omit `displayContent`, and the original text is displayed. The replacement affects only what is rendered on screen: the transcript and what Claude sees keep the original text, and verbose mode shows the original too.